After adding a generous cutoff to a podcast show-notes pipeline built on the Claude API, a developer checks the dashboard. The median and 90th-percentile times look unchanged, and he considers reverting the change as useless.

Flat numbers there are expected. The cutoff is a stop, a limit enforced outside the model, such as `max_tokens`, a cap on calls per task or a task timeout. A stop should be set above what healthy tasks need, so it seldom touches them, and it rarely moves p50 or p90.

A stop is judged on the worst case. He should look at whether the longest tasks are now bounded, and weigh that against the answers lost each time it fired. To shorten typical tasks and p90 he needs other levers, such as effort, model choice or less output, each checked on the eval.